Rotate, reload the variable, restart cloudflared: a programmatic token rotation ends with that sequence on a Docker Compose host running a Claude Platform MCP tunnel (research preview). It assumes `--token-version` is already incremented, the Workload Identity Federation variables are exported, and the working directory is `mcp-tunnel/`. The setup component is re-run with `docker compose run --rm setup`. Next, `export TUNNEL_TOKEN=$(sudo cat data/tunnel-token)` reads the token into the shell. The final command is `docker compose up -d cloudflared`.